An analyst writing a report on AI in legal work needs a measured result, and she wants to know exactly what was tested and where any improvement came from. Anthropic's customer story about Legora, a European legal technology company, reports one: Claude Sonnet 4 scored 18% higher on Legora's proprietary large legal evaluation set across big complex tasks. The story names the biggest sources of the gains as consistency over large tasks and documents, and accurately following complex instructions. When she cites the figure, the analyst should keep its conditions attached. It concerns Claude Sonnet 4 specifically, it comes from Legora's own proprietary evaluation set, it covers big complex tasks, and it is reported by Anthropic in a customer story.